`log-external-gateway.zoom.us` can show up in CORS errors in the browser console of a Zoom Video SDK for Web app. The Zoom plugin's Video SDK reference calls these errors harmless. It attributes them to COOP/COEP headers (Cross-Origin-Opener-Policy and Cross-Origin-Embedder-Policy) blocking telemetry requests, and says SDK functionality is not affected. The message that can be safely ignored looks like this:

```
Access to fetch at 'https://log-external-gateway.zoom.us/...' has been blocked by CORS policy
```